A platform administrator capped the Claude Code version for the company a while ago. Now developers write in that local sessions in the Claude Desktop **Code** tab fail, and the error details say Claude Code is "newer than the maximum version allowed by your organization".

The cap is the `requiredMaximumVersion` setting, the limit an organization puts on the Claude Code version. Local Code tab sessions run a copy of Claude Code that the desktop app downloads and updates itself. Once that copy is newer than the limit, those sessions fail with this error.

The fix belongs to the administrator, so developers who see the message should send it there. The administrator reads the Claude Code version in the message and raises `requiredMaximumVersion` to at least that version, or removes the limit.